Captions, object detection, scene description and other attributes can all be generated for an uploaded image with a single click. The click sends the picture through Claude's vision capabilities, and the resulting analysis comes back as metadata, the descriptive information attached to the image. Anthropic's case study reports this workflow at Wedia, which built Claude into its digital asset management (DAM) platform to analyze and describe client images automatically.